Grace is a freelance assistant who looks after two Shopify stores, a candle maker's and a florist's. She is considering working on them from Claude and has one question first: is there anything that deals with the store as a whole, apart from its individual products and orders?

There is. Among the 24 tools that the Shopify plugin for Claude lists in the Claude marketplace, two are shop-level tools: `get-shop-info` and `switch-shop`. Both names are hyphenated and both refer to the shop itself, while tools such as `get-product` and `get-order` refer to single items inside a store.

By name, `get-shop-info` is the tool for information about the shop, and `switch-shop` is the one for changing shops. The listing gives the names of these two tools without parameters or further description.